**Keeping an organization off Opus in Claude Code**

An admin who disables Opus in Vertex may find that people can still switch models from within Claude Code. For that reason, the approach that works best for turning Opus off organization-wide is a rate limit. On Bedrock or Vertex, that means giving Opus a limit of 0 in the project settings. For an organization that uses the Claude Console, the equivalent control is the Console organization's rate limiting configuration.